In a trip-planning app, the main model gets a second opinion from another model while drafting an itinerary. For later small talk the developer wants consultations switched off, and he has started writing code to scrub old advice from the history.

That scrubbing is unnecessary. With the Claude API advisor tool (beta), he can leave the tool out of `tools` on a later turn while the history still holds `advisor_tool_result` blocks, the records of earlier consultations. Those blocks cause no error provided he keeps sending `anthropic-beta: advisor-tool-2026-03-01`. The model cannot call the advisor on that turn.

Two other things can still return a 400: omitting the tool while an advisor call is pending, and the history-editing check on earlier thinking blocks, which is enforced for every account on Claude Opus 5.6, Claude Sonnet 5.6, Claude Fable 5.2 and Claude Mythos 5.2.